A trivia game shows one Claude-written hint per round, and its developer wants a single string for the hint label, even when no written answer comes back. A Claude Messages API response holds its output in `response.content`, a list of content blocks that each carry a `type`. In Python with the Anthropic SDK, filter those blocks by type and take the first one whose type is `"text"`.

```python
import anthropic

client = anthropic.Anthropic()

response = client.messages.create(
    model="claude-opus-5-6",
    max_tokens=16000,
    messages=[{
        "role": "user",
        "content": [{"type": "text", "text": "Give a hint for the answer 'Saturn'."}]
    }],
)
text = next((b.text for b in response.content if b.type == "text"), "")
```

The generator skips blocks of any other type, and `next` returns the first match. Its second argument, `""`, is the fallback, so `text` becomes an empty string when the response has no text block.